**Q: Is Anthropic's human review something I can just switch off for a Workspace with one field in the Claude API?**

There is a field for it, but turning it off needs Anthropic's approval. In Create Workspace (`POST /v1/organizations/workspaces`, beta organization API), `inference_data_privacy.human_review` sets whether Anthropic's human review applies to the Workspace. It is an object whose `type` is `"enabled"` or `"disabled"`. Omitting it gives `enabled`, and it cannot be null. With approval, the body looks like this:

```json
{
  "name": "Review off",
  "inference_data_privacy": {
    "human_review": { "type": "disabled" }
  }
}
```

The request needs `efs-2026-10-01` in the `anthropic-beta` header, plus an OAuth token or an API key that belongs to a user or a service account.